**Private feed sign-in inside a Windows sandbox**

For a private package feed's sign-in to work in the sandbox, the tools' configuration must be readable, tokens included. On Windows that covers git's `.gitconfig` and `.config\git\config`, Gradle's `.gradle\gradle.properties`, Maven's `.m2\settings.xml`, NuGet's `%APPDATA%\NuGet\NuGet.Config`, pip's `pip.ini` and `pip.conf`, and npm's `.npmrc`. Any token in them is exposed to sandboxed commands. A user can block one for all sessions by excluding it from the grant, or only for their own sessions through `filesystem.denyRead` or `credentials.files`. This exposure is an intentional part of the profile read grant in the Anthropic Sandbox Runtime (srt) Windows alpha.